**Q: Odd thing: a teammate claims that adding one pixel of width to an image can raise its token count on the Claude API by 25. Is that plausible?**

Your teammate is right. Claude counts an image in visual tokens using `ceil(width / 28) * ceil(height / 28)`. Each side is divided by 28 and rounded up separately, and the two results are multiplied.

A 700x700 image costs 25 * 25 = 625 visual tokens. Widen it to 701 px and the width term rounds up to 26, giving 26 * 25 = 650. In Python:

```python
import math

def visual_tokens(width, height):
    return math.ceil(width / 28) * math.ceil(height / 28)

visual_tokens(700, 700)  # 625
visual_tokens(701, 700)  # 650
```

This count is what gets compared with the per-image cap: 4784 on Claude 4.7 and later models, 1568 on all others.